**Worked Example: Commenting a Deployment Command**

The documentation-patterns reference in the plugin-dev plugin's command-development skill (anthropics/claude-plugins-official) names three in-line documentation patterns for Claude Code slash commands: commented sections, inline explanations and decision point documentation. It illustrates the last two with deployment commands. In the code, `$1` and `$2` are positional arguments, and an exclamation mark before a backticked command is the syntax for Bash execution.

The inline explanations example puts an HTML comment beside each pre-flight step to say why the step is there:

```markdown
<!-- We check branch status to prevent deploying from wrong branch -->
Current branch: !`git branch --show-current`

<!-- Production deploys must come from main/master -->
if [ "$1" = "production" ] && [ "$(git branch --show-current)" != "main" ]; then
  ⚠️  WARNING: Not on main branch for production deploy
  This is unusual. Confirm this is intentional.
fi

<!-- Test status ensures we don't deploy broken code -->
Running tests: !`npm test`
```

The branch check guards against deploying from the wrong branch, and the tests guard against shipping broken code. A production deploy from a branch other than `main` produces a warning and a request for confirmation.

A separate example documents a decision point, which is a pause for user input:

```markdown
Target: $1
Current version: !`cat version.txt`
New version: $2

<!-- DECISION POINT: User confirms configuration -->
<!-- This pause allows user to verify everything is correct -->
<!-- We can't automatically proceed because deployment is risky -->

Review the above configuration.

**Continue with deployment?**
- Reply "yes" to proceed
- Reply "no" to cancel
- Reply "edit" to modify configuration

[Await user input before continuing...]
```

Here the comments both mark the pause and justify it by the risk of deployment. After the user confirms, the subsequent steps are automated.